**Comparing tools by action in the ElevenLabs plugin for Claude**

The ElevenLabs plugin in the Claude marketplace manages ElevenAgents voice agents through named tools. Most of the names follow one pattern: the prefix `agents_`, then an action such as `create` or `delete`, then the thing acted on. Comparing the creating and deleting tools side by side shows how the names line up.

| Object | Creating tool | Deleting tool |
|---|---|---|
| Agent | `agents_create` | `agents_delete` |
| Draft | `agents_create_draft` | `agents_delete_draft` |
| MCP server | `agents_create_mcp_server` | `agents_delete_mcp_server` |

In these three pairs only the verb changes. The two tools for the agent itself have the shortest names, with nothing after the verb.

Several other tools also use `create`. For managing agents there are `agents_create_branch`, `agents_create_deployment`, `agents_create_test` and `agents_create_tool`. Procedures have `agents_create_procedure`, accompanied by a tool with a different verb, `agents_compile_procedures`. On the deleting side, `agents_delete_phone_number` is named for phone numbers.

The knowledge base tools, which often use the abbreviation `kb`, line up less evenly. Creation is split three ways, across `agents_create_kb_folder`, `agents_create_kb_text` and `agents_create_kb_url`. Deletion appears as `agents_delete_kb_document` and, in bulk form, as `agents_bulk_delete_knowledge_base`. A second bulk tool, `agents_bulk_move_knowledge_base`, uses the verb `move`. In both bulk names the word `bulk` comes ahead of the verb, and the knowledge base is spelled out in full.